Three quotes arrive on a procurement analyst's desk: a PDF, a spreadsheet, and an email that gives one price for a whole lot and says nothing about the quality clauses. In Step 11, the supplier-quote-request skill in Claude for Manufacturing reads each returned bid, whether PDF, email, spreadsheet or pasted text, into one supplier bid record shape, defined in `shared/contracts/supplier-bid.md`. Every value carries its source.

The governing rule is "Map, never normalise". A lot price is not a unit price, so the email's figure is not recorded as one. Silence on the clauses is not acceptance, so the supplier is not marked as agreeing. A bid that strays from the mandated format lists every field not supplied in `fields_missing`, and the skill drafts a restatement. The records appear in the reply as a summary table and are saved.